**Why a scripted Claude Code run starts in `default` mode**

Ravi, a build engineer, runs a nightly `claude -p` job through a third-party provider. His script never names a permission mode. After an update to Claude Code 2.1.302, he finds the job starting in `default` mode when he wanted auto mode.

This is a change listed for that release. In 2.1.302, `claude -p` and Agent SDK sessions with no permission mode start in `default` mode in any of three cases: on third-party providers, with telemetry off, or on a fresh install. Ravi's job matches the first case, and the change applies because he set no mode.

To keep auto mode, he passes it explicitly:

```bash
claude -p "summarize today's failing tests" --permission-mode auto
```

With `--permission-mode auto` on the command line, the session keeps auto mode.